A travel-industry newsletter uses an agent to search the web and draft background briefs. The editors want slightly more thorough drafts, and the developer wonders what a larger model would add to the bill.

Anthropic's Messages API runs on DeepResearch Bench II, a rubric-graded research benchmark, give a direct comparison on the 44 tasks that every setting answered and the judge fully graded:

| Setting | Score | Cost per task |
| --- | --- | --- |
| Claude Sonnet 5.5, `high` effort | 57.2% | $1.13 |
| Claude Opus 5.5, `medium` effort | 59.6% | $1.68 |

Claude Opus 5.5 led by 2.4 points, with a 95% interval of 1.0 to 3.8, for about 1.5 times the cost. That makes Opus 5.5 at `medium` a candidate to test on the newsletter's briefs, compared on cost per completed task. The lead holds on those 44 tasks; across all 50, counting stopped attempts as 0, no measurable lead remained.